Before announcing a new slide-building assistant to staff, a desktop support lead at an engineering firm needs to know which machines can run it. His fleet mixes Windows PCs, Macs, and people who work only in a browser.

Claude for PowerPoint, the add-in for Pro, Max, Team, and Enterprise plans, runs on three kinds of PowerPoint:

- PowerPoint on the web.
- PowerPoint on Windows with a Microsoft 365 subscription, build 16.0.13127.20296 or later.
- PowerPoint on Mac, version 16.46 or later, which also needs macOS 13.3 or later.

He therefore checks two things on each Windows PC, the subscription and the build number, and two things on each Mac, the PowerPoint version and the macOS version. Staff who use PowerPoint on the web are already on a supported option.